**Who remembers my agent's configuration between runs? With the Claude Agent SDK it was always my code.**

In Claude Managed Agents (beta), the server does. The Agent SDK has you construct `ClaudeAgentOptions(...)` in Python, or `options` in TypeScript, for every run. Managed Agents needs a single `client.beta.agents.create(...)` call (`POST /v1/agents` with curl, `ant beta:agents create` in the CLI), after which the agent is persisted and versioned server-side.

Any update that changes the agent produces a new version. A session names the version it uses, as in this Python call:

```python
session = client.beta.sessions.create(
    agent={"type": "agent", "id": agent.id, "version": agent.version},
    environment_id=environment.id,
)
```

Because sessions can be pinned to a specific version this way, you can promote a newer configuration or roll back to an earlier one without a deploy.